**Authenticating an agent to an MCP server**

An MCP server that needs authentication can be served from a Claude Managed Agents vault in two ways, and both are looked up by `mcp_server_url`. For OAuth, the developer stores `access_token` and `expires_at`, and may add a `refresh` block so that Anthropic renews the token automatically; `token_endpoint_auth.type` accepts `none`, `client_secret_basic` or `client_secret_post`. That category is `mcp_oauth`. Where a single unchanging `token` is all that is involved, the vault category to use is `static_bearer`.